Ten columns are, in the words of the guideline, "Enough to tell the story, not so many you lose the thread" in a comparable company analysis. Half are valuation metrics: Market Cap, Enterprise Value (EV) and 3 multiples. The other half are operating metrics: Revenue, Growth and 2-3 measures of margin or efficiency. A sheet with over 15 metrics probably carries noise and should be cut hard. Anthropic's comps-analysis skill, in the market-researcher plugin of its financial-services GitHub repository, names this the "5-10 Rule".